Yusuf, a backend developer, takes a repository address from an old team wiki and uses it to add a plugin catalog to Claude Code. The command fails with `Invalid git URL`, and he starts testing his network connection.

The refusal comes from a check on the address itself. Claude Code checks every git address before running git, whether you are adding a marketplace (a catalog it installs plugins from), installing a plugin, or running an update. It refuses an address whose protocol it doesn't support. It also refuses an address that git could read as naming a different server or folder than the one the address shows.

The text after the address in the message names what to change. Yusuf rewrites the address as the message says and runs the command again.